A DevOps engineer is asked to keep a colleague's workshop project running full time, and her habit is to put web apps on a platform that runs code only when a request arrives. For the Research Desk app in Anthropic's anthropics/cwc-workshops repository, that is the wrong target. The app is intentionally not aimed at serverless hosting, because its orchestrator is a long-lived in-process watcher: it watches the head of research agent's session and answers its `dispatch_analysts` tool calls by starting analyst sessions.

For a long-lived deployment, she builds and runs the container:

```bash
docker build -t research-desk . && docker run --env-file .env -p 3100:3100 -v desk-data:/srv/research-desk/data research-desk
```

The command reads environment variables from `.env`, publishes port 3100, and mounts the `desk-data` volume at `/srv/research-desk/data`.